# One user turn, five API requests: a counting exercise

A user of Anthropic's Python orchestration-mode example (Claude API, with a model and platform that support mid-conversation system messages) creates `ModeAgent(MODEL)` and calls `turn("Review this repository")` once. The mode makes the model delegate work to subagents through a `Workflow` tool. The new object has `mode_on=True`, `_mode_announced=False`, `_exit_pending=False` and `_turns_since_reminder=0`.

Before any request, `turn()` appends the user message and then the `MODE_ENTER` system message. The system entry goes second because it has to follow a user turn, and placing it there leaves earlier cached content untouched. Suppose the responses arrive as follows:

| Request | `stop_reason` | `tool_use` block? | Loop action |
|---|---|---|---|
| 1 | `tool_use` | yes | run the tool, continue |
| 2 | `pause_turn` | no | append assistant content, repeat |
| 3 | `tool_use` | yes | run the tool, continue |
| 4 | `max_tokens` | yes | answer the calls with errors, continue |
| 5 | `max_tokens` | no | return the joined text |

The deciding lines, reached after the `pause_turn` check, are:

```python
calls = any(block.type == "tool_use" for block in response.content)
if response.stop_reason not in ("tool_use", "max_tokens") or not calls:
```

When that condition holds, the turn ends. `MAX_MAIN_TURNS` caps the requests if it never does.

**What is `_turns_since_reminder` afterward?** It is 1. Sending `MODE_ENTER` reset it to 0, and the increment sits outside the tool loop, so five requests count as one user turn toward `TURNS_BETWEEN_REFRESHERS`.

**How many system messages were added?** One. It stays in `self.messages`, the single list that the next `turn()` call extends.